The Increase Requests resource of the Claude API sits in the organization part of the API reference, under spend limits. It consists of four endpoints that share the base path `/v1/organizations/spend_limit_increase_requests`. Two of them read data: list and get. The other two act on a pending request: approve and deny.

```
GET  /v1/organizations/spend_limit_increase_requests
GET  /v1/organizations/spend_limit_increase_requests/{spend_limit_increase_request_id}
POST /v1/organizations/spend_limit_increase_requests/{spend_limit_increase_request_id}/approve
POST /v1/organizations/spend_limit_increase_requests/{spend_limit_increase_request_id}/deny
```